**Q: I'm about to try the Claude API from Java for the first time. What has to be on my machine, and where does the source file live?**

The Claude API Java quickstart asks for two things: a JDK at version 25 or later, and one build tool on your `PATH`. That tool can be Gradle or Maven; you don't need both. Create the project directory with a Java source directory inside it:

```bash
mkdir -p claude-quickstart/src/main/java && cd claude-quickstart
```

Save the code as `QuickStart.java` in the project's Java source directory, which is usually `src/main/java/`. The project also needs a build file that pulls in the Anthropic Java SDK: `build.gradle.kts` for Gradle or `pom.xml` for Maven. With those in place, Gradle users type `gradle run`, and Maven users type `mvn compile exec:java -Dexec.mainClass=QuickStart`.